**Q: How many levels of management for a 500-person company, per Anthropic's HR plugin?**

Between four and six. The org-planning skill in the human-resources plugin of anthropics/knowledge-work-plugins has a table of healthy org benchmarks, and its row for management layers gives "4-6 for 500 people" as the healthy range. That figure is tied to an organization of 500 people, and it is the only headcount for which the table gives a layer range. The warning sign in that row is about having too many layers, which the skill says leads to slow decisions; its wording is "Too many = slow decisions".